**Which settings decide who gets Claude in Chrome? Can I do it per role?**

Two settings control Claude in Chrome. One is the organization-level toggle, **Enable for your team**, found in **Organization settings > Claude in Chrome**, which enables or disables the extension for the entire Team or Enterprise organization. The other is a per-role capability that admins can grant to a role or withhold from it. Per-role control comes with a condition: that capability applies to Enterprise organizations using custom roles. Don't expect Claude Cowork access to carry over, because Claude in Chrome has its own permission and doesn't inherit a user's Cowork access.